**How to ask Claude for an artifact**

These steps follow Kevin Martin's article "How the Claude Code team uses Artifacts," dated December 16, 2026. An artifact is anything Claude makes for you, whether a document, a dashboard, a prototype or a small interactive tool.

**1. Describe what you want to see.** Making an artifact begins with asking Claude for one and saying what it should show. If you have never made one, Martin suggests starting from this template and filling in the bracketed part:

```
Make an artifact that shows [what you want to see].
```

**2. Revise in plain language.** When the first version arrives, tell Claude in ordinary words what you would like changed.

**3. Consider how long it will matter.** Martin separates two kinds of artifact with the question "How long will this artifact remain relevant?" An ephemeral artifact supports one moment, such as a meeting or a review, and gets no upkeep. A living artifact supports ongoing work, such as a project or a product launch, and people come back to it.

**4. For a living artifact, plan its upkeep.** Martin notes that living artifacts need upkeep. His example of a request for one is:

```
Make an artifact my team can use daily. Pull live data from [connector], and show when the data was last refreshed.
```

This second prompt asks for more than the starter template. It says the team will use the artifact daily, it has a slot for the connector that supplies live data, and it asks for the time of the last refresh to be displayed.